The Energy Aspects connector for Claude includes a library of quantitative timeseries among the content it draws on. Five subjects are covered by this library: supply, demand, inventories, flows, and prices. It also supports point-in-time queries against historical releases. The connector gives AI agents access to energy market data across oil, gas, power, and related markets.